The `system` field, the `tools` and the messages of a Claude Messages API request should stay unchanged for the rest of the conversation once that request has been sent. The `system` field holds the system prompt. If any of these parts is altered later, sending `thinking` blocks back to a model with preserved thinking can return a 400 error.